Cache pricing on Claude Fable 5.1 favors reading over writing: a prompt cache read costs 0.025x the input price, while cache writes keep the standard multipliers. A keep-alive request, which re-reads the prefix with `max_tokens: 0` to keep the 5-minute cache warm, is therefore cheap, and the extra paid to write to the 1-hour cache is the larger bill. Anthropic measured one exception: with 45-minute pauses, the keep-alive requests together cost more than that write premium. Read prices differ by model, so 0.025x is not a universal figure.